**Run looks paused and I have a fix ready. Keep waiting?**

*I interrupted a Claude Managed Agents (beta) session, and its dynamic workflow run never sent `workflow_run.status_ended`. I was told to always wait for the end before touching anything.*

"Always" is too strong. The default is to let an open run end and then ask the agent for its workflow, since you can't get it while a run is open. There are three exceptions: the run is paused, its state is unclear, or it could go on for hours. Yours fits one of the first two, because after an interrupt the events might not show whether a run paused or kept going. Make the change now, and note that it's an inference from the run's events and threads and not from its workflow.